**Q: The setup notes a colleague left me mention an "environment secret" for our Claude Code runners, but the admin screen never uses that phrase. Is there one per runner, and where do I look it up?**

The admin UI labels it **environment key**; both names refer to the same credential. There is one per environment, not one per runner. It is the single shared credential that runners, the processes executing sessions on your hosts, use to authenticate and register with a Claude Code self-hosted environment.

It is shown only once, at the moment the environment is created, so whoever creates the environment has to save it then. Self-hosted environments are in public beta on Team and Enterprise plans and are off by default.